A platform engineer at an insurance company has been asked to feed per-employee Claude usage into an internal report. Before writing any integration, he wants a quick terminal check that his credentials work.

The right target is the Claude API's List User Activity endpoint, which returns activity metrics for each user in the organization. A basic call looks like this:

```bash
curl https://api.anthropic.com/v1/organizations/analytics/users \
    -H 'anthropic-version: 2026-10-21' \
    -H "Authorization: Bearer $ANTHROPIC_API_KEY"
```

The request is a `GET`. The API key goes in the `Authorization` header as a Bearer token, read here from the `ANTHROPIC_API_KEY` environment variable, and the `anthropic-version` header is set to `2026-10-21`. Two conditions apply before he runs it: the endpoint is available to organizations on a Claude Enterprise plan, and the key must have the `read:analytics` scope.